**Input approval for production-sourced Claude evals**

Input approval is the pause at which a Claude app's owner reads an eval's proposed cases and says yes before work continues. It has an extra job when the cases were sourced from production data, such as transcripts or logs. At this point the owner also confirms being comfortable with this exact set living in the repository, having seen the specific inputs that would be stored there.